`client.organization.users.update()` and `client.organization.users.remove()` are the Python SDK methods of the Claude Admin API for changing an existing organization member. The first assigns a new role through the `role` keyword, and the second removes the person from the organization. Both take the user ID positionally. In a Claude Console organization, run them with an `org:admin` access token in `ANTHROPIC_AUTH_TOKEN` and with `ANTHROPIC_API_KEY` unset.

```python
client = anthropic.Anthropic()

user = client.organization.users.update(
    "user_01WxYzAbCdEfGhJkMnPqRsTu", role="developer"
)

removed_user = client.organization.users.remove("user_01WxYzAbCdEfGhJkMnPqRsTu")
```